A developer who wants Claude on Google Cloud will find two offerings there. The one that Google runs inside its Agent Platform is named Claude Models on Google Cloud (Google managed), where "Google managed" signals that Google is the operator. Code reaches Claude on that offering either through an Anthropic SDK client or through cURL requests.